A new field dropped quietly is the kind of bug a hand-written list can cause when it misses a member. Only in such cases does the list call for a tripwire test, meaning a test that checks it against the generated type. The preferred approach avoids complete lists of generated fields, variants or names by passing through whatever the code does not handle, and it uses generated types instead of hand-written copies. This guidance is in the design rules of the anthropic-sdk-typescript `CLAUDE.md`.